Cached message blocks in Claude prompt caching never survive an adjustment to thinking parameters, while cached tools and system content are lost only on models that place those parameters earlier in the rendered prompt. The cause is that the settings become part of the prompt itself. The settings in question are the thinking mode and, for extended mode, the `budget_tokens` value, together called the thinking configuration.